**Q: The Claude Approvals summary says I don't count as an approval on my own pull request. Can I change that, and can I take it back later?**

Comment `@claude approve` on your own pull request, as a new comment containing only that text. This needs write access, and a pull request from a fork also needs the commit's full SHA.

To withdraw the approval, edit or delete every `@claude approve` comment that you posted; each one has to be dealt with. Claude Approvals doesn't count an edited comment as an approval, so editing an old comment back to its original wording won't restore it. To approve again after withdrawing, post a fresh comment.